**Q: Why would Anthropic's `/claim-chart` skill want to know how I got my documents before charting anything?**

Documents from disclosure or discovery may carry use restrictions. The litigation-legal skill tells Claude to ask, before working with a set of litigation documents: "Were any of these documents obtained through disclosure or discovery in legal proceedings?" If the answer is yes, Claude is to confirm one of three things: the use is within the proceedings in which the documents were disclosed, you have permission or consent, or the documents are now public. Without that confirmation, Claude is told to flag: "⚠️ Disclosed documents may have use restrictions. Confirm this use is permitted before proceeding."